**The six-month research vision in Anthropic's life sciences guide**

Anthropic's Enterprise AI Transformation Guide for Life Sciences closes with a chapter titled "The vision: AI-first enterprises that reshape life sciences." It opens by telling readers that their organization could look different six months from now. For research teams, Anthropic pictures discovery timelines compressed by months. The gain would come from AI agents that synthesize decades of literature and surface novel targets. This is presented as a possibility, not as a measured result.